Late on a Friday, a sourcing analyst sees that an investigation blames a resin vendor for cracked enclosures. He would like to start collecting quotes from other vendors straight away, though nobody has yet put their name to the finding.

In Anthropic's Claude for Manufacturing plugin, that request stops at a gate. The `root-cause-capa` skill emits a supplier-caused flag when purchased material is the leading candidate cause, and the flag carries its own `approval_state`. The `supplier-quote-request` skill blocks on anything that is not approved.

The reasoning is that a supplier-caused determination needs a human owner. It says that a vendor caused a defect, which is a commercially significant claim, and it starts a search for an alternate source. The analyst's next step is to get a person to own and approve the determination; the quote work waits on that.